**Q: When did message batches arrive in the Ruby SDK? Could you delete a batch?**

Both came in the same release. The Anthropic Ruby SDK (anthropic-sdk-ruby) added support for the Message Batches API in version 0.1.0-alpha.1, released on 2025-04-08. That alpha also added the message batch delete endpoint, so Ruby code could delete a message batch through the SDK as of that release. Batch support therefore predates the 1.x line: it was already in the SDK before version 1.1.0 came out on 2025-05-22.